**`max_tokens: 0`: which request to resend**

`max_tokens: 0` on a resent request preserves the prompt cache while an async tool call is pending on the Claude Messages API. The request to repeat is the previous one: the request that Claude answered by calling the wait tool, which it uses when it has nothing else to do until a result arrives. Send it before the cache expires, because a wait longer than the cache's lifetime loses the cache. Some requests can't use `max_tokens: 0`, so confirm that yours can.